# Pre-flight checklist: before an admin accepts Anthropic's standard BAA

Turning on HIPAA readiness in the Claude Console lets an organization process protected health information (PHI) with eligible Claude API features. The change is permanent, and no administrator can disable it later. Confirm each item first.

- [ ] **This is the right organization.** Enforcement happens at the organization level. If the company also wants general-purpose API access, that work needs an organization of its own, separate from the HIPAA-ready one.
- [ ] **The standard Business Associate Agreement (BAA) is acceptable.** The Console path uses Anthropic's standard BAA and is open to eligible organizations. A company that requires a negotiated BAA works with its account team instead.
- [ ] **The organization has no ZDR arrangement.** The self-serve configuration isn't available to an organization with a zero data retention (ZDR) arrangement.
- [ ] **The admin holds the HIPAA management permission.** Organization admins with that permission see the **HIPAA compliance** card.
- [ ] **The card is visible.** Open the Data privacy page at `platform.claude.com/data-controls/privacy`. If the address leads to a different page, the card is on that page. When a dropdown menu appears at the top and the card is missing, choose **Organization**.
- [ ] **The person accepting has authority.** The agreement is accepted as an authorized legal representative of the organization.
- [ ] **Both documents will be downloaded.** These are the BAA and the HIPAA Implementation Guide. Each step opens only after the prior document is downloaded, and the enablement is tied to the exact BAA version that was downloaded.
- [ ] **The schedule allows for a delay.** After acceptance, HIPAA readiness controls can take up to an hour to apply.